**Migrating from `/v1/organizations/tunnels`**

Code that calls the Claude Admin API endpoints at `/v1/organizations/tunnels` can keep calling them during a migration window, because they remain available for that period. Those endpoints have been superseded, however. Their successor lives at `/v1/tunnels`, needs the `anthropic-beta: mcp-tunnels-2026-06-22` header, and is a research preview that may change without a deprecation period. Anthropic calls this successor the Tunnels API.